Issuing the proxy's server certificate, renewing it, and holding the certificate authority (CA) key in your own certificate system all fall to you if Kustomize or `kubectl apply` is how the MCP tunnel stack for Claude Enterprise gets deployed. You also create the CA, which an Owner or Primary Owner then adds in claude.ai. Neither a setup token nor supplying only a CA meets the requirement for these two tools. They need the option called your own server certificate.